# Design note: storing Get Cost By Dimension results in a table

**Goal.** Load responses from the Claude API's beta endpoint `GET /v1/organizations/analytics/cost` into a reporting database, one record per row.

**Envelope.** A 200 response consists of `data`, `data_refreshed_at`, `has_more` and `next_page`. Only `data`, the array of rows, becomes records. We copy `data_refreshed_at`, the timestamp of the export that served the response, onto each record, because values can be revised until about 7 days after the end of the calendar month in which the usage falls. The two paging fields drive the loader and are not stored.

**Row layout.** Following Anthropic's example response, a row contributes `starting_at` and `ending_at` as timestamp columns, its `cost` object as measure columns, and its `group` object as dimension columns.

**Measures.** The example has `amount` of `"41280.000000"`, `list_amount` of `"51600.000000"`, `currency` of `"USD"` and `requests` of `128`. We parse the two string amounts into decimal columns and load `requests` straight from its JSON number.

**Dimensions.** We create a column for each key that `group` carries in the example: `actor`, `actor_type`, `agent_id`, `api_key_id`, `claude_project_id`, `claude_tag_category`, `claude_tag_user_id`, `context_window`, `cost_type`, `deployment_id`, `environment_id`, `inference_geo`, `model`, `organization_id`, `product`, `rbac_group_id`, `service_tier`, `session_id`, `slack_channel_id`, `speed`, `tags`, `token_type`, `user_profile_id` and `workspace_id`. The columns allow nulls, since fields such as `model` and `session_id` are populated only when requested through `group_by[]`. Because `actor` and `tags` are objects, they go into JSON columns.

**Caveat for totals.** Rows grouped by `rbac_group_id` overlap when a user belongs to several groups, so their sum can exceed the organization's total. For the true total, the loader runs the same query without `group_by[]`.